Rates charged only by a failover upstream never reach clients of a Claude apps gateway. For each model ID that a client may request, the gateway sends the `pricing.overrides` row belonging to the first upstream serving it, provided that upstream has no `groups` list, and it sends the `multiplier` as well. This happens on servers running Claude Code v2.1.268 or newer, and only for managed policies whose `cli` block hasn't defined the setting itself. The setting that receives these values is `modelPricing`.